# Decision guide: where to put an auto mode rule in Claude Code

Claude Code's auto mode replaces routine permission prompts with a classifier. When its behavior doesn't fit your environment, the right setting depends on the direction of the change.

| Situation | Setting |
|---|---|
| The classifier repeatedly flags a routine pattern that the default exceptions don't cover | `autoMode.allow` |
| A destructive risk specific to your environment is missed by the defaults, and a user request should be able to clear it | `autoMode.soft_deny` |
| An action must be blocked even when the user asks for it | `autoMode.hard_deny` |
| You need a hard block by tool pattern that runs before the classifier | `permissions.deny` |
| You need to stop one tool call made by code in a Code Mode session | `permissions.deny` |

The last row follows from how Code Mode is reviewed. There the classifier checks each piece of code as a whole against `hard_deny` and `soft_deny` before the code runs, so a specific call inside the code needs a `permissions.deny` rule.

Write the three `autoMode` fields as arrays of plain-language sentences:

```json
{
  "autoMode": {
    "allow": [
      "$defaults",
      "Deploying to the staging namespace is allowed: staging is isolated from production and resets nightly"
    ],
    "hard_deny": [
      "$defaults",
      "Never send repository contents to third-party code-review APIs"
    ]
  }
}
```

Both lists carry `"$defaults"`. Include that literal string in any list you set, whether `environment`, `allow`, `soft_deny`, or `hard_deny`, so that its built-in rules are kept. Lists you leave out need no attention, since each section is evaluated on its own. Setting only `environment`, for example, leaves the default `allow`, `soft_deny`, and `hard_deny` lists as they were.